**Is there a full Python example that prints Claude's thinking summary and then the answer, live?**

*First week with the Claude API. I'd like one script to start from.*

This program uses the Anthropic Python SDK and Claude Opus 5.6. It asks for summarized thinking (a summary of Claude's reasoning), labels each content block as it opens, and prints chunks immediately:

```python
import anthropic

client = anthropic.Anthropic()
prompt = "Three notebooks cost $12. With 8% tax, what do five cost?"

with client.messages.stream(
    model="claude-opus-5-6",
    max_tokens=16000,
    thinking={"type": "adaptive", "display": "summarized"},
    messages=[{"role": "user", "content": prompt}],
) as stream:
    for event in stream:
        match event.type:
            case "content_block_start":
                print(f"\n[{event.content_block.type}]")
            case "content_block_delta":
                delta = event.delta
                match delta.type:
                    case "thinking_delta":
                        print(delta.thinking, end="", flush=True)
                    case "text_delta":
                        print(delta.text, end="", flush=True)
```

The `content_block_start` case prints the label. The `content_block_delta` case prints `delta.thinking` for summary chunks and `delta.text` for answer chunks, with `end="", flush=True` so the output runs continuously.